**`share_status`** gives a skill's share status in rows from the Claude API's beta Get Skill Usage endpoint (Claude Enterprise, `read:analytics` scope). It applies to claude.ai only and is one of `private`, `organization` or `public`. The value is null for skills used only in Claude Code or Office, which have no per-skill share-status concept, and when share-status reporting is not yet available for the organization. Results can be narrowed with `filter[]=share_status:{value}`:

```
GET /v1/organizations/analytics/skills?date=2026-07-01&filter[]=share_status:organization
```